"Do you want Rivet SDK, or direct OAuth + REST without Rivet?" is the question Claude is told to ask when planning begins for a server-side Zoom integration, so that the user's preference is confirmed first. Rivet is recommended for scaffolding a server faster, but using it is optional. The instruction comes from the `rivet-sdk` skill, part of the partner-built Zoom plugin in Anthropic's anthropics/knowledge-work-plugins repository.